A medication dosing block is model-specific `<medical_guidance>` text that a Claude API developer adds to the system prompt. If web search is available, such as through the web search tool, the block has Claude look up the label of the children's medicine and then confirm it against an official copy, with DailyMed given as an example. This instruction appears in the versions for Claude Sonnet 5.6 (for medicine that wasn't prescribed), Claude Haiku 5.5, Claude Sonnet 4.6, Claude Haiku 4.5, and the shared group that includes Claude Opus 5.5. Checking the label first adds latency and search costs.